A site reliability engineer named Tomás wants to know whether an AI agent can track down bugs. His test tasks read like this: here is the error from the log, here is the test that fails, please fix it. Scores are high, and he doubts they mean much.

His doubt matches a check called "Agentic tasks: symptom, not investigation" in the audit checklist of the eval-audit-and-sweep skill, from Anthropic's "Picking the Right Model" workshop. For tasks that ask an agent to diagnose or fix something, Claude is told to check how much of the investigation the prompt hands over. A description that already contains the log line, the failing test name or the relevant file measures whether the model can read a hint, not whether it can find one. The preferred design gives the agent only what a user would plausibly report and lets it fetch the rest.